At a firm that builds training simulations for firefighters, an engineer fills the backup list with whichever Claude models look strongest. The call is rejected with a 400 error that begins:

```text
'{entry}' is not a valid fallback target for '{model}'.
```

He is configuring server-side fallback, the Claude API beta (header `server-side-fallback-2026-07-01`) that retries a refused request on another model named in `fallbacks`. Each requested model has its own set of permitted fallback models, and every entry must come from that set. Three kinds of entry trigger the error: a model outside the set, the requested model itself, and a model that the caller can't access.

To see the valid choices, he retrieves the requested model, with the beta, at `GET /v1/models/{model}` and reads `allowed_fallback_models`. He then names only models from that field that his account can access.